**New to this. What does "identity provider-issued" mean when people talk about auto-connect for Claude connectors?**

It describes who creates the identity assertion. In Enterprise Managed Auth, which Claude calls auto-connect and offers on Team and Enterprise plans, Claude hands the connector's authorization server a signed JWT called an identity assertion and receives an access token in return.

When the assertion is identity provider-issued, the customer's own identity provider issues and signs it, under that provider's own issuer URL. It does this for a user who signed in to Claude through the organization's single sign-on (SSO). These assertions work with Okta today.

The other kind is Claude-issued, where Claude does the issuing and signing. Both kinds share one token format and one exchange at the token endpoint.